Chainguard, according to its Claude Marketplace listing, supplies engineers and AI agents with artifacts that it describes as hardened, trusted, and production-ready. The listing names three reasons organizations use the product. The first is to prevent AI supply chain attacks, the second is to increase engineering velocity while reducing toil, and the third is to maintain continuous compliance.